A work email is part of both routes that Anthropic gave, on July 16, 2026, for getting a business plan for Claude. One route is for signing up: the person goes to claude.ai/login, signs up with the work email, and picks the Team plan. The upgrade route uses claude.ai/upgrade, visited from a Free, Pro, or Max account that is on the work email. Either path starts a Claude Team plan.